Uploading a customer list, replacing one, building a custom web-event or ad-engagement audience and creating a lookalike are ways of working with audiences in the Spotify Ads API. Audiences can also be listed, retrieved and edited, and eligible datasets can be inspected. Within the Spotify Ads API plugin on the Claude marketplace, which handles Spotify advertising through conversation, these tasks fall to the component named audiences.